A recipe-app startup finished connecting Claude to its ingredient database last Monday. Now a developer notices that the credential used during installation expires tomorrow and starts drafting a job to refresh it every week.

The job isn't needed. That credential is the setup token of an MCP tunnel in Claude Enterprise. Its purpose is to let the tunnel stack's setup component add, view, and revoke the tunnel's certificate authorities (CAs), which sign the server certificate. It lasts 1 or 7 days, and a running install doesn't need it.

The remaining step belongs to an Owner (Owner or Primary Owner), who revokes the setup token after setup. When the team later has to replace a CA, an Owner creates a new setup token in claude.ai for that work.